The value `schema_enforcement_failed` is new to anyone migrating from Claude Opus 5.5, Opus 5, Opus 4.8, 4.7, 4.6, 4.5, 4.1, Claude Sonnet 5.5 or Sonnet 5, since none of those models return it. Claude Opus 5.6 can give it as the stop reason when a structured outputs or strict tool use response does not match the schema, which is rare. On Amazon Bedrock, an error comes back instead. Move to the latest version of the SDK and update the code that reads responses.